Spring cleaning on a live carpooling app turns up three login callback addresses that nothing uses. The developer wants to delete them and add `http://127.0.0.1` for debugging on her laptop, but she's afraid of disturbing Claude account login for real riders.

These edits are safe to make. On a live Sign in with Claude OAuth app, a redirect URI is the address that the browser returns to after sign-in. Adding one on `localhost`, `127.0.0.1`, or `[::1]` needs no proven domain and starts no review. Removing or reordering redirect URIs works the same way.

Check the app's state in the Claude Console first. While a review is in progress, any redirect URI change, these included, needs the homepage on a proven domain, one verified through a DNS TXT record. Sign in with Claude is a Beta Service.